Claude, running in the Claude desktop app, can research exercises for a specific need and save a structured routine directly to the Apple Notes app. The needs it covers include physical therapy, general fitness, injury recovery and flexibility. The result is one organized program that the user can open during a workout, rather than tips collected from several websites. Saving to Apple Notes works through a desktop extension of the app on a Mac. Claude's exercise research does not replace medical advice from a doctor or physical therapist.